**What sorts of things can I ask the Wix plugin for Claude to build? A few sample prompts would help me get started.**

The Wix plugin's marketplace listing suggests six prompts to try when building features for a Wix CLI app:

- "Create a dashboard page for managing customer orders"
- "Add a backend API endpoint for handling form submissions"
- "Build a site widget that displays a product carousel"
- "Add a service plugin for custom shipping rate calculations"
- "Set up a data collection for storing user reviews"
- "Create a dashboard modal for editing product details"

Each one is a plain sentence that names the kind of piece to build and says what it is for.